**A bad JWT, a stray parameter, a malformed request**

Three app-side mistakes cause a Linked billing refresh in the Claude Platform OAuth beta to be rejected while the customer's tokens remain unrevoked. A client assertion JWT that `auth.claude.com` doesn't accept yields `invalid_client`. Sending `scope` with the refresh, or taking `billing:attribution` off the app, yields `invalid_scope`. A request that needs correcting in some other way gets another `4xx`, such as `invalid_request`. Each can be resent once its cause is repaired. `invalid_grant` is the `4xx` that falls outside this group.